**Where do the outputs of a Claude API Message Batch end up? `results_url` is null for me.**

A null value is expected while the batch is still running, because `results_url` is filled in only once processing ends. That happens when every request has succeeded, errored, been canceled or expired. The field then links to a `.jsonl` file with the results of the batch's requests. In the Claude API example the address follows the pattern `https://api.anthropic.com/v1/messages/batches/<batch id>/results`:

```json
"results_url": "https://api.anthropic.com/v1/messages/batches/msgbatch_013Zva2CMHLNnXjNJJKqJ2EF/results"
```

The file isn't guaranteed to list results in the order you sent the requests. Pair each result with its request by `custom_id`, the ID you gave that request when you created the batch.